A draft written for a brand is checked against that brand's do's and don'ts before Claude presents it to the user. The draft itself is produced by applying the brand's guidelines on voice, tone, messaging and terminology. This order, generation followed by validation, is set out in the enforce-voice command of the Brand Voice plugin, which Tribe AI built for Claude Cowork.